# Review: corrections to a Claude Tag handoff checklist

A departing admin left four lines for a successor who will oversee Claude Tag in Slack. Each has an error.

> "Raise a channel's spend limit from the analytics page."

The analytics page at `claude.ai/analytics/claude-tag` is read-only. It presents spend trends, projections, and per-channel reports to anyone who can view the Analytics dashboard, but nothing can be changed there.

> "Spend limits are on the main Claude Tag admin page."

They have a separate home. An admin changes them on the usage page, `claude.ai/admin-settings/usage/claude-tag`, where each channel's spend appears against its limit. That page is unavailable when the organization bills through a reseller.

> "Any admin can delete memory entries from the Activity page."

Only an Owner can edit or delete memory entries. The usual way to change a channel's memory and routines is to talk to Claude in that channel. Owners review them on the **Activity** page, through the **Memory** and **Scheduled work** tabs.

> "Turn on review of personal connector results for the sales channel only."

This setting can't be limited to one channel. The **Personal connectors** tab under **Claude's access** applies across the whole organization. It holds the topics an Owner adds to the sensitive-content check, plus an Enterprise plan option for Claude to hold each result of a member's connector task for that member's review before posting.